Adaptive thinking comes always on with Claude Fable 5.2, Claude Opus 5.6 and Claude Sonnet 5.6. Claude Haiku 5.5 also supports it but is not listed as always on. In this mode the model settles how much to think, and the effort parameter steers that decision. Unless a request sets effort explicitly, the Claude API uses `high` for Fable 5.2 and `medium` for Opus 5.6, Sonnet 5.6 and Haiku 5.5.